Not every call that the Claude API refuses from a `limited` Claude Managed Agents cloud sandbox gets tailored text the way fallback credit, vault, and memory requests do. The remaining restricted calls share catch-all wording chosen by status code. For a 403, the message is `Access restricted by network policy. Contact IT Administrator.` For a 400, it begins `Requests sent from a sandbox with restricted network access are not allowed to use this endpoint.` Such calls should run outside the sandbox. The feature is in beta under `managed-agents-2026-04-01`.